A wedding planner's seating tool needs its first working conversation with an agent. The developer has created a Claude Managed Agents session in TypeScript and wants to know which calls come next, and in what order.

Starting the session takes three steps. First, open the session's event stream. Second, send the kickoff event, a `user.message` whose content is a text block. Third, loop over the stream to consume events.

```ts
const stream = await client.beta.sessions.events.stream(session.id)
await client.beta.sessions.events.send(session.id, {
  events: [{ type: 'user.message', content: [{ type: 'text', text: 'Hello' }] }],
})
for await (const event of stream) { /* ... */ }
```

The order of the first two calls matters. If `events.send` ran before `events.stream`, the agent might handle the message and emit its first events while the seating tool had nothing listening, and the tool would miss them.